tinyfish-automation is the default component for browser automation and web automation in the TinyFish plugin for Claude. It is a goal-driven agent that acts on websites in a live cloud browser. The component is intended for tasks that need a real browser to act on a site, such as navigating websites.